Salesforce in Claude uses an individual Salesforce sign-in for every member. After a Claude Primary Owner or Owner has configured the Salesforce MCP connector for the organization, each member signs in to Salesforce with their own account the first time they use the plugin. Salesforce in Claude is a beta plugin, available on all paid Claude plans to organizations that Salesforce approves through its beta sign-up.